`model`, `max_tokens` and `messages` are the three arguments in a basic Claude Messages API request made with the Anthropic Python SDK. In the call below, `model` is `claude-opus-5-6`, `max_tokens` is 1024, and `messages` is a list with one entry that has a `role` of `"user"` and a string as its `content`.

```python
import anthropic

message = anthropic.Anthropic().messages.create(
    model="claude-opus-5-6",
    max_tokens=1024,
    messages=[{"role": "user", "content": "Hello, Claude"}],
)
print(message)
```